**Can I see each step my Agent SDK agent takes in my tracing tool, and is it stable enough to build dashboards on?**

You can see each step, though tracing is in beta. With `CLAUDE_CODE_ENHANCED_TELEMETRY_BETA=1` set, every step of the Claude Agent SDK's agent loop becomes an OpenTelemetry span that you can inspect in your tracing backend. You also need telemetry switched on and a trace exporter chosen:

```python
OTEL_ENV = {
    "CLAUDE_CODE_ENABLE_TELEMETRY": "1",
    "CLAUDE_CODE_ENHANCED_TELEMETRY_BETA": "1",
    "OTEL_TRACES_EXPORTER": "otlp",
    # ... OTLP protocol, endpoint and headers ...
}
```

As for stability, span names and attributes may change between releases while tracing is in beta, so dashboards that depend on them may need updating. Metrics and log events do not need the beta variable.